Jason Clinton, Deputy CISO at Anthropic, is the speaker in the webinar "Secure the Advantage: A CISO's Guide to Agentic AI", where he breaks down how he evaluates the capability-versus-risk tradeoff at the center of decisions to approve agentic AI. His treatment covers which agentic capabilities are ready for enterprise deployment, which ones aren't, and what controls matter when the system being governed can take actions on its own.